**The three credentials of a Managed Agents self-hosted sandbox**

Claude Managed Agents can run with an environment whose config is `{"type": "self_hosted"}`. The agent loop stays with Anthropic, while tools execute on your infrastructure, driven by a worker process that long-polls Anthropic's work queue. Three credentials appear in such a setup, and each has a different origin and reach.

The first is the environment key, held in `ANTHROPIC_ENVIRONMENT_KEY`. It looks like `sk-ant-oat01-...` and grants access to the work queue of a single environment. You create it in the Console by choosing "Generate environment key" on the environment page. On Claude Platform on AWS and on Claude Models on Google Cloud (Anthropic managed), Console-generated environment keys don't work, and workers authenticate differently.

The second is `ANTHROPIC_WEBHOOK_SIGNING_KEY`, which begins with `whsec_`. It matters only if you use webhook-driven wake, where it verifies the signature on incoming webhooks. The SDK's `client.beta.webhooks.unwrap()` finds it in the process environment without being handed the value.

The third is the `secret` on a work item, exposed as `ANTHROPIC_WORK_SECRET`. Nobody on your side creates it: Anthropic issues it on the work item when that item is claimed. Its scope is one session. With it, the worker posts that session's events and reads and writes the memory stores attached to the session.

| Credential | Format | Reach |
|---|---|---|
| `ANTHROPIC_ENVIRONMENT_KEY` | `sk-ant-oat01-...` | One environment's work queue |
| `ANTHROPIC_WEBHOOK_SIGNING_KEY` | `whsec_...` | Webhook signature checks |
| `ANTHROPIC_WORK_SECRET` | Issued per session | One session's events and memory stores |

Because the work-item secret belongs to one session, it should travel only to the sandbox that serves that session. Container images, shared volumes and logs are all wrong places for it.